**Claude Platform on AWS has same-day parity, so per-message effort should work on Mythos there, right? We're weighing it against Microsoft Foundry.**

No. Per-message `effort` (set in a system message's `output_config`, beta `mid-conversation-output-config-2026-07-01`) is in beta on Claude Platform on AWS, but not for the Claude Mythos models.

Foundry covers every model that has the feature: Claude Fable 5.1 and 5.2, Mythos 5.1 and 5.2, Opus 5, 5.5 and 5.6, Sonnet 5.5 and 5.6, and Haiku 5.5. Deployment type is the catch. Claude Opus 5.6 and the Fable and Mythos models get it only on Hosted on Anthropic deployments. To use Claude Mythos 5.2 with per-message `effort` on Foundry, choose Hosted on Anthropic.